The completion checklist of the Default Attack Surface Reduction stage, in the Claude Security plugin's attack-surface-analysis skill, requires measured results. They are the lines of code that the gates would make unreachable (absolute and as a percentage of core, with "core" defined), the entry points that the gates would close out of the total, and per-candidate axis movement, such as default-reachable to explicit opt-in. The pin from the starting instructions, which every reachability claim is relative to, is recorded with the results.